**Q: I called Anthropic's endpoint for listing our organization's API keys and got exactly 20 back, but we have a few hundred. Is it capped at 20?**

Twenty is the default page size, not a ceiling. On the Claude API's List API Keys endpoint (`GET /v1/organizations/api_keys`, in the beta organization reference), the `limit` query parameter controls how many items come back per page. It defaults to `20` and accepts any value from `1` to `1000`.

```bash
curl "https://api.anthropic.com/v1/organizations/api_keys?limit=1000" \
    -H 'anthropic-version: 2026-10-21' \
    -H "Authorization: Bearer $ANTHROPIC_API_KEY"
```

With a few hundred keys, `limit=1000` fits them on one page. An organization with more than 1000 keys still needs several requests: check `has_more` in the response and pass `last_id` as `after_id` to continue.